The asset-comps writing style guide, found at `asset-comps/references/04-writing-style.md` in Anthropic's anthropics/life-sciences repository, tells Claude to cite patents through Google Patents, and gives accessibility as the reason. The link is built from the patent's publication number:

```
https://patents.google.com/patent/<publication number>
```

A USPTO link is listed as the alternative, for cases where the official text of the patent is needed.